**Q: I've run engineering teams for years. Does Cognition see Devin staying a single engineer that takes tickets, or is something bigger planned?**

The long-range vision is bigger, according to Walden Yan, co-founder and CPO of Cognition. In a Q&A with Anthropic, he said of the company's AI software engineer: "The far-out vision is Devin not just being an IC engineer, but giving it much higher-level goals, having it come up with its own tasks, and spin up its own engineering team to go execute on." IC stands for individual contributor. Yan's description has three parts: people set much higher-level goals, Devin devises the tasks itself, and Devin creates its own engineering team to carry them out. He presented this as a far-out vision for where Devin could go.